Someone looking for a `delete` method on federation issuers, federation rules or service accounts will not find one in the Anthropic Python SDK's method reference. What these resources offer is archiving, done with a POST to a path ending in `/archive`, for example /v1/organizations/federation_rules/{federation_rule_id}/archive or /v1/organizations/federation_issuers/{federation_issuer_id}/archive. The response is the `FederationRule`, `FederationIssuer` or `ServiceAccount` object. The method is named `archive` on `client.organization.federation.rules`, `client.organization.federation.issuers` and `client.organization.service_accounts`.

```python
# client: SDK client
archived = client.organization.service_accounts.archive(
    service_account_id
)  # ServiceAccount
```